**`ant apply` in a shell without a terminal**

`ant apply`, the Anthropic CLI's file-to-API sync for Managed Agents, normally prints a plan and asks for confirmation. With no terminal available, as in a coding agent's shell, it prints the plan and exits; changes are made only when `--yes` is passed. That flag represents approval of the entire plan, which includes everything `claude-lock.json` (the record of applied resource IDs) already tracks, so resources beyond the named files may be created or changed.

```sh
ant apply --dry-run -v agents/summarizer.md   # review first
ant apply --yes agents/summarizer.md          # after approval
```